**Does the Zoom plugin for Claude have anything on Zoom's healthcare endpoints?**

Yes. The Zoom plugin, a partner-built Claude plugin kept in Anthropic's `anthropics/knowledge-work-plugins` GitHub repository, ships a Zoom Healthcare API reference inside its rest-api skill. Within the plugin folder (`partner-built/zoom-plugin`), the file is `skills/rest-api/references/healthcare.md`. It calls itself the "Authoritative endpoint inventory for Healthcare" and says that it mirrors the official Zoom API Hub OpenAPI document for that product area. In practice it is a catalog of what can be called: a table giving each operation's HTTP method, path, short summary and operation ID.